Scraped Zoom Contact Center reference pages are not to be treated as canonical API surfaces, according to the samples validation reference in the contact-center skill of the partner-built Zoom plugin for Claude. The stated reason is that these pages include parser artifacts, leftovers of the scraping process, specifically `TODO` and error pages. The warning is one of the drift signals the reference lists.